# When Several Agents Are Justified

A multi-agent system is an architecture in which multiple LLM instances run with separate conversation contexts and are coordinated through code. Anthropic opened a series of posts on such systems with "Building multi-agent systems: When and how to use them," published January 23, 2026, and written by Cara Phillips with contributions from Paul Chen, Andy Schumeister, Brad Abrams, and Theo Chu.

The article concludes that multi-agent systems are "powerful, but not universally appropriate." Before taking on the complexity of several coordinated agents, a team is asked to confirm three things: that genuine constraints exist, that decomposition follows context, and that clear verification points exist.

The first of these checks concerns motive. A team should be able to point to a real constraint that a multi-agent design solves, and the article offers three examples: context limits, opportunities for parallelization, and a need for specialization. They correspond to the three situations in which Anthropic reports that multiple agents consistently outperform a single agent: when context pollution degrades performance, when tasks can run in parallel, and when specialization improves tool selection or task focus. Outside those situations, the article says, coordination costs typically exceed the benefits.

Overhead explains why the constraint has to be genuine. Each added agent is another potential point of failure, another set of prompts to maintain, and another source of unexpected behavior. Anthropic reports having seen teams invest months in elaborate multi-agent architectures, only to find that improved prompting on a single agent achieved equivalent results. The article also notes that this calculus continues to evolve as models improve.